**Settings that the VS Code extension and the Claude Code CLI have in common**

A developer who uses Claude Code both in VS Code and on the command line has some configuration that serves both. Permission rules, hooks, and environment variables belong to Claude Code settings, which the VS Code extension and the CLI share. An organization can set them through managed settings, a team can share them among its members, and an individual can write them in `~/.claude/settings.json`.